A home renovation contractor used many subcontractors and cannot remember which ones sent back their tax paperwork. Two parts of the 1099 prep package, defined by the tax-season-organizer skill in Anthropic's Small Business plugin, help him see the gaps.

The 1099-NEC candidates table has five columns: payee name, total paid, data sources, W-9 status, and notes. The 1099-NEC is the form the skill ties to contractors paid USD 600 or more for services. W-9 status takes one of three values: on file, missing, or unknown.

A separate missing W-9 action list follows the table. It is a numbered list of the contractors who need to provide a W-9 form before filing, with the amounts paid and a reminder to request the form. He can work down it by number, and the package's summary notes the January 31 filing deadline.